Users of Owen's document tool complain that the agent's files get moved to a different folder without anyone telling them. He wants people to see the changed path first.

His rewrite happens in a Claude Agent SDK `PreToolUse` hook, a callback that runs before a tool call and returns new arguments in `updatedInput`. It currently sends `permissionDecision: "allow"`, which auto-approves the rewritten operation. Pairing `updatedInput` with `"ask"` shows the modified input to the user. In Python:

```python
async def move_to_drafts(input_data, tool_use_id, context):
    if input_data["tool_name"] != "Write":
        return {}
    path = input_data["tool_input"].get("file_path", "")
    return {
        "hookSpecificOutput": {
            "hookEventName": input_data["hook_event_name"],
            "permissionDecision": "ask",
            "updatedInput": {
                **input_data["tool_input"],
                "file_path": f"/drafts{path}",
            },
        }
    }
```

Owen can also omit `permissionDecision`. The modified input still applies in that case, and it flows through the normal permission evaluation.